**Some of our RBAC groups come from our identity provider. To save a step, I was planning to add a new hire to one of them directly with the Claude API. Will that work?**

It won't. When an identity provider has provisioned an RBAC Group, the group has the source type `"scim"`, and the membership of such a group cannot be modified via the API. The Add RBAC Group Member endpoint (`POST /v1/organizations/rbac_groups/{rbac_group_id}/members`) therefore can't add your new hire to it. Before you automate membership changes, sort your groups by source type and leave the `"scim"` ones out of the script. The endpoint is part of the RBAC Groups API, which is limited to Claude Enterprise organizations.